**The `description` field and skill activation in Claude Code**

The `description` field in the frontmatter of a `SKILL.md` file says when a plugin's skill should be used. According to Anthropic's `plugin-structure` skill, Claude Code autonomously activates skills based on task context matching this description. A skill here is a plugin component stored in its own subdirectory of `skills/`.

```markdown
---
name: Skill Name
description: When to use this skill
version: 1.0.0
---
```